After Claude sorted his Outlook inbox by priority, a finance operations lead has three messages that need answers today and little time to write them.

He can stay in the same conversation in the Claude app, where the Microsoft 365 connector gives Claude access to his email and documents. Claude drafts replies based on the email thread and relevant documents, and he then copies the drafts into his inbox. The request should say which emails to answer and what each response should accomplish:

"Draft three email responses: Reply to Finance (confirm I'll send the Q3 budget variance data by end of day Tuesday, apologize for delay). Reply to Legal (confirm vendor agreement will be signed and returned by Tuesday 3 PM). Reply to IT (approve contractor access request for the staging environment, apologize for 4-day response delay)."